Customer-managed encryption keys (CMEK) backed by AWS KMS are set up in three stages. First, an AWS KMS key is created. Second, the key's policy grants Anthropic access to it. Third, the key is put to use in Claude Platform or Claude Enterprise. One group of organizations takes a different route: when the Claude Console sidebar displays **Account managed by AWS**, the procedure to follow is the separate CMEK setup for Claude Platform on AWS, not this one.